**The same input schema 400 on every Claude Code request**

If `tools.N.custom.input_schema: JSON schema is invalid` returns each time Claude Code sends a request, check which version is installed. Releases earlier than v2.1.300 lacked the retry that resends a request without the parameters of the tool the API rejected, so any request carrying that tool failed in the same way. On one of those releases, go to the shell and run `claude update`.